**Who's speaking in that Code with Claude session about AI-native startups, and what do they cover?**

The session is "Building AI-native: what three founders bet on and what they'd change," and it is a discussion with three founders: Varun of Clay, Madhav of Emergent and Shain of CFO Silvia. They talk about two things. One looks back at the calls that defined their companies. The other looks forward, at how they are deciding what to ship next as the frontier keeps moving.